A museum's two-person tech team writes audio-guide scripts with Claude Opus 4.5 and runs a side experiment on Claude Mythos Preview, both through the Claude API. The director asks which tools will need rework, and how soon.

Both models are deprecated, meaning they are retiring soon. Claude Opus 4.5 has a fixed date: Jan 22, 2027. Claude Mythos Preview (`claude-mythos-preview`, which has no alias) has no date yet; its retirement is TBA.

The suggested move from Claude Opus 4.5 is `claude-opus-5-6`. The successor to Claude Mythos Preview is `claude-mythos-5-2`, which is for verified organizations only; others use `claude-fable-5-2`.

These statuses hold for the Claude API, Claude Platform on AWS, Microsoft Foundry and Claude Models on Google Cloud (Anthropic managed). Amazon Bedrock and Claude Models on Google Cloud (Google managed) keep their own schedules.